**Which project threads use your machine's hooks, MCP servers, and permission rules**

To have a task in a Claude Code project (public beta) use the hooks, permission rules, MCP servers, tools, and files set up on your own computer, it has to run there and not in the project's cloud environment. Running locally comes with trade-offs. The project's memory files aren't loaded at the start, though its instructions are, and work happens only while the computer stays awake and Remote Control stays on. This behavior belongs to threads that Claude starts through Remote Control.